The compact prompt skeleton for Sora 2 Image-to-Video (`sora2-i2v`) in the QuickDesign skill, from anthropics/claude-plugins-community, has four lines:

```
<scene description with subject + setting + lighting + mood>.
The person says: "<verbatim quoted speech>".
No music score. No subtitles or on-screen text.
<aspect ratio> format.
```

It opens with a description of the scene, gives the spoken words verbatim in quotation marks, suppresses music and on-screen text, and closes with the aspect ratio followed by the word `format.`